The coding agent behind a real-estate listings site runs Claude Opus 5.5 at `high` effort on every ticket. Quality is fine, but the monthly spend has outgrown the budget, and the developer is considering a switch to another model.

Lowering effort on the current model is the thing to try first. Effort is a per-request Claude Platform setting that exchanges cost for intelligence. On Anthropic's subset of the SWE-bench Pro software engineering benchmark, measured against `high`, Claude Opus 5.5 gave these results:

- At `medium`, its default, it scored about 2.5 points lower for about 70% of the cost per task.
- At `low`, it scored about 8 points lower for about a third of the cost.

Each setting averages two runs. The developer can run a sample of real tickets at `medium` and `low`, then see whether the site's own results tolerate the drop.